A drift checker at a meal-kit company compares saved expectations with Claude Enterprise's live setup, and it flags two mismatches. Outbound network access for running code shows as disabled, and the automatic user provisioning mode isn't the one on file. Nobody remembers editing either.

Both values depend on another feature. The checker reads the Compliance API's effective organization settings (`GET /v1/compliance/organizations/{org_uuid}/settings`), which report enforced state after dependencies between features are applied:

- `code_execution_network_egress_enabled` is `false` whenever code execution is off.
- `sso_provisioning_mode` reports a configured SCIM (System for Cross-domain Identity Management) mode only while directory sync is enabled.

The developer therefore asks first whether code execution or directory sync was turned off in that linked organization. To see who did it and when, she searches the Activity Feed, where changes to most of these settings appear as events.